**Does either fix for retained turns save more thinking?**

No. When client-side compaction leaves recent turns whose thinking no longer matches the history, on Claude Haiku 5.5 or another Claude model with preserved thinking, that reasoning is gone whether the app removes it or the Claude API does. The choice therefore comes down to how the loss is expressed. A developer who wants the removal visible in the harness strips thinking from the retained turns, deterministically and with a record. A developer who wants the smallest change sets one request field to `drop_block`.